Some tools were missing from the menu in Sasha's chat client, but only with one particular server. The logs showed a reply containing `"nextCursor": ""`. Sasha's loop used a truthiness test on that field, read the empty text as "nothing left" and stopped fetching.

The client speaks the Model Context Protocol (MCP), where `nextCursor` carries the pagination cursor, an opaque string marking a position in the result set. Specification version 2026-07-28 states that an empty string is a valid cursor and MUST NOT be treated as the end of results. More generally, a client must make no determination based on the cursor's value other than whether a non-null value was provided. Sasha replaces the truthiness test with a check for a non-null value, and the client now sends the empty string back as `params.cursor` in its next `tools/list` request.